**Auto mode in Claude Code blocked a tool call with "a hook changed this call's input after the model wrote it". That has to be my mod's `tool.call` hook, right?**

Not necessarily. The message doesn't identify which hook was responsible. Three kinds can cause it: a mod's `tool.call` hook, a mod's `turn.step` hook, or a `PreToolUse` hook in your settings.

As for why it was denied: in auto mode, a server-side classifier reviews the tool call. One of those hooks altered the call's input after that review happened, so the review no longer covers what would actually run. Claude Code refuses the call and gives `a hook changed this call's input after the model wrote it` as the reason.